**Keeping a history of choices in an asset-comps run**

What every phase did, and the decisions taken along the way, are preserved across an entire run of the asset-comps skill from the anthropics/life-sciences GitHub repository. Claude is told to extend this log each time it writes `progress.json`, leaving all earlier entries in place and overwriting none of them. The log lives in the field named `iteration_notes`, and on completion it holds the earlier notes plus the final phase's:

```json
"iteration_notes": "[the notes so far, with this phase's added]"
```